**Risk register for a Claude Opus 5.6 rollout**

Four services are moving their Messages API calls to Claude Opus 5.6. Each entry names a risk, the condition that triggers it and the response.

**R1: The Amazon Bedrock endpoint lacks the model.** The search service calls `bedrock-mantle`, while the ID `global.anthropic.claude-opus-5-6` belongs to `bedrock-runtime` and, through its `global` prefix, allows AWS to route worldwide. *Response:* look for Claude Opus 5.6 in the `bedrock-mantle` supported models. If it is absent, call `bedrock-runtime`, but first confirm support there for the features in use, such as token counting.

**R2: Prompt processing moves.** The chat service has an Azure-hosted Claude Sonnet 5.6 deployment on Microsoft Foundry. Claude Opus 5.6 is hosted only on Anthropic, so the switch changes where prompts are processed. The same holds for Azure-hosted Claude Opus 5.5, 5 and 4.8 and Claude Sonnet 5 and 5.5. *Response:* record the change, create a Claude Opus 5.6 deployment, and send its name as the model ID.

**R3: An easy-looking migration hides work.** From Claude Sonnet 5.6, thinking and tool choice settings carry over and the default effort stays at `medium`. *Response:* check the data retention requirement, budget for higher input and output prices, and replace every Sonnet model named as a fallback or as an advisor (the advisor tool is in beta).

**R4: The savings forecast is too optimistic.** The archive and export services run Claude Opus 4.6 and Claude Opus 4.5. The per-token price of Claude Opus 5.6 is below theirs and below that of Claude Opus 4.1, but identical text can use more tokens. *Response:* rebuild the forecast from token counts on Claude Opus 5.6.